Files stored with Anthropic for reuse across Claude requests persist after those requests finish. Retention ends only with an explicit delete or with the arrival of the file's configured expiration. This describes the Claude Files API, whose zero data retention (ZDR) eligibility is marked as not eligible.